The team behind a code-review bot has a ticket to build notifications: tell customers when the payment connection starts, when they remove it, and when they are close to their budget. Someone asks whether customers would end up hearing the same news twice.

They would. Linked billing, the beta feature of Claude Platform OAuth that lets a customer's Claude organization pay for an app's Claude API usage, comes with emails from Anthropic. They go to the customer organization's Admin and Billing members when the connection is made, when the customer unlinks the app, and when spend hits 80 percent of the app's spend cap, the monthly limit on what the app can bill. With a $150 cap, that warning arrives at $120. The team can weigh its ticket against what Anthropic already sends.